**Q: How much work is it for Magnific to roll a new Claude model out across its product teams?**

Little, by Magnific's account, because every team at the AI creative platform calls models through the company's own internal AI gateway. When Magnific made Claude Opus the default for enterprise users of its main agents in July 2026, that was a configuration change. Francisco Castro, Magnific's VP of Engineering, explained: "Claude sits behind our existing AI gateway, so a new integration takes days, not weeks." He also said: "Enabling a new Claude model for every team is now an infrastructure-as-code change." The gateway keeps every Magnific team on the latest Claude models.